**Q: My Claude Managed Agents prompt explains when to spawn copies via `{"type": "self"}` and says nothing else about delegation. Anything missing?**

Yes, a line about workflow runs. In Claude Managed Agents (beta), an agent whose roster is only `self` keeps dynamic workflows on (`"workflows": {"type": "enabled"}`), so its `system` prompt has to state when to start a run. A run handles work with many pieces better than a roster does. For example, tell the agent that when a request needs dozens of sources read, it should start a workflow run that reads them in parallel and combines the findings.

One exception applies: an agent answering questions one at a time that delegates a question's reading to itself sets `workflows: {"type": "disabled"}` and omits that line, unless the question spans hundreds of documents.